A database administrator at a charity finds that former helpers are missing from mailing lists and that messages keep coming back undelivered. Montgomery County Food Bank had records in separate donor, email and volunteer platforms. Marketing and Communications Manager Jay Martin and Data Analytics Manager Stephanie Arend wanted a past volunteer to appear in the right email and donor lists for targeted campaigns, but third-party import tools never closed the gaps. With Claude Fable, they began to match records across the three platforms, and email bounces fell. Arend said data cleanliness had been "a faraway, 'one day we'll figure it out' goal" until Fable helped the team turn the corner. The team keeps donor records, which hold personal information, out of Claude.